A small business owner holding a list of prospects needs to know which company to approach first. Setting that working order is the chief purpose of a lead list, according to the scoring guide for lead-finder, a skill in Anthropic's Small Business plugin (GitHub repository anthropics/knowledge-work-plugins). The order comes from three ratings on a 0 to 10 scale, for profile match (fit), current activity (signal) and access to the decision-maker (reachability), weighted 40%, 40% and 20%:

```
score = (fit x 0.4) + (signal x 0.4) + (reachability x 0.2)
```